Auto, the Claude Enterprise model router released in beta on December 14, 2026, picks a model once a chat contains a specific task, such as drafting a document or analyzing data. Not every chat begins with one. If the opening message is a greeting like "Hi, Claude" or a general question, the chat usually starts on Claude Sonnet 5.5 until there is a task to match.